**An agent that always reasons first**

One Claude Platform product never runs with Claude's pre-answer reasoning switched off, and it doesn't ask the developer to configure that reasoning either. The feature, called thinking, is permanently on there, and its configuration is chosen by the product. A developer who reviews an agent's definition for a way to enable or disable it will find no `thinking` field to fill in. The product that works this way is Managed Agents, in contrast with the Messages API, where `thinking` is a request setting.